On a four-person platform team, the engineer finishing her rotation is asked for weekly numbers on incidents and pages. She worries that this means one more report to build and wonders where the data would come from.

Anthropic's On-Call Kit avoids the separate report. Its on-call health metric, which covers incidents and pages week over week, split business-hours vs. off-hours, plus false pages, is produced as a required section of every weekly handoff. The kit's `eval/replay.md` points to `skills/handoff/` for this; a skill in the kit is a markdown instruction file that tells Claude how to do one job. Because the handoff is written anyway, measurement costs nothing extra.

The raw data also exists already. It is the paging audit trail, which comes from rule 3a in the kit's CLAUDE.md. The engineer finds the figures in the handoff itself.